The Brevo plugin for Claude provides three tools for SMS campaigns. According to its Claude marketplace listing, Claude can draft SMS campaigns, which are saved directly to the user's Brevo account for the user to review before sending. The SMS tools among the plugin's 21 are named as follows:

```
sms_campaigns_get_sms_campaigns
sms_campaigns_get_sms_campaign
sms_campaigns_create_sms_campaign
```